If `claude plugin marketplace add` answers `Claude Code reserves this name and cannot register a marketplace under it`, check whether the marketplace is named after something every JavaScript object carries. Claude Code v2.1.296 or later refuses seven such member names for plugin marketplaces: `valueOf`, `toString`, `toLocaleString`, `propertyIsEnumerable`, `isPrototypeOf`, `hasOwnProperty`, and `constructor`.